An organization that wants to know its Claude API rate limits can open platform.claude.com/settings/limits in the Claude Console, which shows the current limits and the usage tier. As of the June 26, 2026 increase, Claude Haiku and Claude Sonnet have the same limits as Claude Opus within each tier. The change needed nothing from customers and reduced nobody's limits. It also merged the usage tiers into three, named Start, Build, and Scale.